A letter demanding unpaid money, as Anthropic's claude-for-legal repository lays it out, opens with a single paragraph on the parties and their relationship, then sets out the obligation with its dates and its basis in a contract section, invoice or order. It describes the default, names a specific amount, deadline and payment method, and warns of referral to counsel, interest, fees, collections and litigation. Where relevant it adds a preservation notice before the signature block. This seven-part order is the payment demand skeleton that the litigation-legal plugin's `/demand-draft` skill uses when no seed doc is available as a template.